**Q: Claude told me in a Slack DM, "I couldn't find a Claude Code environment for your account. Set one up at claude.ai/code and try again." Do I really have to go build one? Channels never complain.**

Usually you don't. Despite the wording, this Claude Tag reply tends to mean a brief lookup failure rather than a missing environment. Mention Claude again, and the retry normally clears it. You see it in one-to-one DMs and not in channels because those DMs run on your own claude.ai account rather than the organization's setup. Only if the message keeps coming back should you check your environment at `claude.ai/code`, since the one your account is set to use may no longer be available.